# Old habits and their replacements after adopting adaptive thinking

Developers who built on extended thinking in the Claude API learned habits suited to a fixed budget. Here is what replaces each habit once a request to Claude Opus 4.6 or Claude Sonnet 4.6 uses `thinking={"type": "adaptive"}` in the Anthropic Python SDK.

**Habit: tune depth by editing `budget_tokens`.** That field lived inside `thinking` and belongs to extended thinking. The adaptive control is `output_config.effort`, written as `output_config={"effort": "high"}`, for example. Resist mapping the old number onto a level. The model's recommended level is the starting point, and comparisons on your own evaluations settle the choice.

**Habit: treat the first block as thinking.** Extended thinking ran at the start of each assistant turn, whereas adaptive thinking runs when the request calls for it. Select content by type:

```python
for block in response.content:
    if block.type == "text":
        print(block.text)
```

**Habit: reject a final assistant turn that lacks a leading thinking block.** Extended thinking required one. With adaptive thinking, that turn may start with any block.

**Habit: never force tool use while thinking is on.** The combination returns an error under extended thinking. Under adaptive thinking the behavior is model-dependent, so check it for the specific model in use.

**Habit: size `max_tokens` against a known budget.** The budget is gone, yet `max_tokens` still needs room for the thinking as well as the answer. If responses come back with `stop_reason` equal to `max_tokens`, either increase `max_tokens` or choose a lower effort level.